**As far as I remember, the Claude API had two special data options, ZDR and HIPAA. Is that still the whole list?**

No, the list now has three entries. Anthropic's data handling arrangements for the Claude API are:

1. Legacy zero data retention, shortened to Legacy ZDR.
2. HIPAA readiness.
3. Enterprise Frontier Safeguards, shortened to EFS ZDR, which is in beta.

To find out whether a particular API feature falls under one of them, check Anthropic's feature eligibility table, which lists the features that each arrangement covers. Outside these three arrangements, Anthropic's standard retention policies apply, and they are published as a commercial data retention policy and a consumer data retention policy.